**Capping turns, choosing a model and controlling tools in Claude Code Action v1.0**

Several settings in Claude Code Action v1.0 are expressed as Claude Code CLI flags. A conversation is limited to ten turns with `--max-turns 10`, and the Claude model is chosen with `--model`. Tools are switched on with `--allowedTools Edit,Read,Write` and off with `--disallowedTools WebSearch`, while MCP server configuration is added with `--mcp-config`.

```yaml
- uses: anthropics/claude-code-action@v1
  with:
    claude_args: |
      --max-turns 10
      --allowedTools Edit,Read,Write
      --disallowedTools WebSearch
```

All of these flags go into one multi-line YAML string, the `claude_args` input.